**I'm new to this and a colleague mentioned FactSet AI-Ready Data for Claude. I assumed it's basically a price feed and nothing more. Is that right?**

No, prices are one part of it. According to its Claude marketplace listing, FactSet AI-Ready Data brings four kinds of FactSet content into Claude: global prices, fundamental analysis, earnings estimates and research insights. The stated purpose is to enhance financial analysis, earnings estimates and investment research. The listing describes the data as trusted and institutional-quality, and those descriptions are the listing's own. Claude reaches the data and analytics through AI-powered tools, such as FactSet_GlobalPrices, FactSet_Fundamentals and FactSet_EstimatesConsensus.